Intuit QuickBooks in Claude, the plugin that lets Claude categorize transactions, reconcile accounts, and manage bills in QuickBooks, comes with a warning: Claude can make mistakes. Users should check each change before approving it. For financial or tax decisions, they should talk to a qualified accountant. The plugin is available in the United States on web and desktop.